**I keep getting a 400 when trimming our Claude IP allowlist. Where's the actual reason, and what usually blocks removals?**

Look in `error.details.error_code`. The Claude Admin API's IP allowlist endpoints (beta, header `admin-ip-allowlist-2026-10-22`) put the code there, with related fields next to it in `error.details`. Two codes guard against removals while the allowlist is on:

- `ip_allowlist_would_lock_out`: the new list leaves out the address you are sending from. That address comes back in `current_ip`, so add a range that covers it.
- `ip_allowlist_cannot_remove_last_range`: the new list is empty. Keep at least one range, or have someone turn off the allowlist in settings first, since the API can't turn it off.

In either case the request was refused and nothing was saved.